Version 1.3, with `Action.OpenUrl` and `Action.Submit` only, is the supported contract for working on RingCentral Team Chat Adaptive Cards through Claude's RingCentral plugin. Inside that boundary, an authenticated user can have cards composed, posted, updated and deleted. The skill that carries out these four operations, and that is held to this contract, is named `manage-adaptive-cards`.